`workspace_role` is the required String argument of the `anthropic_workspace_service_account` resource that sets the role of a service account in a workspace. The Anthropic Terraform provider, in public beta, lists four available values for it: "workspace_admin", "workspace_developer", "workspace_restricted_developer" and "workspace_user". One of them is written as a quoted string in the resource block.

```terraform
  workspace_role     = "workspace_admin"
```